A how-to question about the Voiceflow product, or a request to build, customize, deploy, inspect or debug an agent or a website widget, falls to one broad skill in Claude's Voiceflow plugin. The claude.com listing makes two claims about how this skill operates: it passes tasks along to focused skills, and it cites current documentation when it states facts. That skill is called voiceflow.